# Worked example: porting an MCP integration from TypeScript to Go

A team has a TypeScript program that connects to a local Model Context Protocol (MCP) server and sends its tools, prompts and resources to the Claude API. It relies on the Anthropic SDK's client-side MCP helpers, functions that convert MCP types into Claude API types. The team is rewriting the program in Go.

**Dependencies.** The TypeScript project installed the Anthropic SDK and the MCP SDK together:

```bash
npm install @anthropic-ai/sdk @modelcontextprotocol/sdk
```

In Go, the helpers form the `mcp` subpackage of the Anthropic SDK, and that subpackage builds on the MCP Go SDK:

```bash
go get github.com/anthropics/anthropic-sdk-go/v2/mcp
```

**Tools.** The original converted MCP tools with `mcpTools(tools, mcpClient)` and passed them to `client.beta.messages.toolRunner()`, the beta tool runner that handles tool execution automatically. The Go version calls `mcp.NewBetaTools(tools, session)` and uses the result with `client.Beta.Messages.NewToolRunner()`.

**Prompts.** TypeScript's `mcpMessages(messages)` puts MCP prompt messages into Claude API message format. Go's counterpart, `mcp.ToMessage(message)`, takes a single `message`, so the port applies it to each message of the prompt.

**Resources in messages.** Wherever the old code called `mcpResourceToContent(resource)` to get a content block, the new code calls `mcp.ResourceToBlock(resource)`.

**Resources for upload.** `mcpResourceToFile(resource)` maps to `mcp.ResourceToFile(resource)`. Both convert a resource to a file object for upload.

The team also asked whether the port could drop its MCP client and use the MCP connector's `mcp_servers` parameter (beta) instead. It cannot, because that parameter suits URL-accessible remote servers where only tools are needed, and this program uses a local server, prompts and resources.